A nonprofit's communications officer likes the idea of describing a donation page and having it built for him. He still wants to look it over, change a few details and decide for himself when it goes public. On some days he would rather just do the editing by hand.

The Webflow listing on the Claude marketplace says that anything an agent builds through Webflow MCP, the connection between Claude and Webflow, opens in Webflow's visual editor. There the user reviews and adjusts the work before publishing. The editor is also the way to take over manually: the listing says to open it "whenever you want to take over by hand." The officer can let the agent build the page, inspect it in the visual editor, make his own corrections and then publish.